Message threads on Claude Models on Google Cloud (Google managed) have one status in every configuration: unavailable. Resumable Messages, the beta feature that continues a stopped turn with a resumption token, is supported on that platform, and `thread` is on its general list of fields that a resuming request can change. That listing doesn't bring threads to the platform. A request that enables Resumable Messages has no threads there, and a request that leaves the feature off has none either.